**`claudeCodeVersion` in the Claude Agent SDK for TypeScript**

`claudeCodeVersion` is a field that version 0.2.6 of the Claude Agent SDK for TypeScript added to `package.json`. Its purpose was to let code determine programmatically which version of the Claude Code CLI (command-line interface) was compatible with the SDK.